**I heard that summarizing old turns while keeping new ones verbatim is Opus-only. Would a Haiku or Sonnet model work?**

It is not limited to Opus. Keep-tail compaction (beta, header `compact-2026-09-04`) supports these models on the Claude API:

- **Haiku:** `claude-haiku-5-5`
- **Sonnet:** `claude-sonnet-5-6`, `claude-sonnet-5-5`, `claude-sonnet-5`, `claude-sonnet-4-6`
- **Opus:** `claude-opus-5-6`, `claude-opus-5-5`, `claude-opus-5`, `claude-opus-4-8`, `claude-opus-4-7`, `claude-opus-4-6`
- **Fable:** `claude-fable-5-2`, `claude-fable-5-1`, `claude-fable-5`
- **Mythos:** `claude-mythos-5-2`, `claude-mythos-5-1`, `claude-mythos-5`, `claude-mythos-preview`

Haiku has one supported model and Sonnet has four. Cloud platforms can offer a shorter list. For example, Amazon Bedrock supports Claude Sonnet 5.5, Claude Sonnet 5 and Claude Haiku 5.5 for this feature but not Claude Sonnet 5.6 or Claude Sonnet 4.6, while Bedrock's `bedrock-runtime` supports all five.